The `"hooks"` object is the top level of the example Claude Code hook configuration in the claude-automation-recommender skill's hooks-patterns reference (claude-code-setup plugin). Its keys are event names, here `"Notification"`. Each event holds an array of entries, and every entry has a `"matcher"` plus its own `"hooks"` array of objects with a `"type"` of `"command"` and a `"command"` string.

```json
{
  "hooks": {
    "Notification": [
      {
        "matcher": "permission_prompt",
        "hooks": [
          {
            "type": "command",
            "command": "afplay /System/Library/Sounds/Ping.aiff"
          }
        ]
      }
    ]
  }
}
```